# Review Comments: An Inline Payload Measured Against SEP-1319

The TypeScript definition under review is the inline form of the Model Context Protocol (MCP) `tools/call` request. The comments apply the reasoning of SEP-1319, the MCP proposal created on 2025-08-08 that replaces this style.

```ts
export interface CallToolRequest extends Request {
  method: "tools/call";
  params: {
    name: string;
    arguments?: { [key: string]: unknown };
  };
}
```

**Comment on `params`.** The full parameter structure, `name` and `arguments`, lives inside the RPC method definition and has no name of its own. SEP-1319's principle asks for something else: structures used as `params` or as `result` should be defined as standalone, named schemas, with the method definition using a reference. For this method, the proposal names the schema `CallToolRequestParams`.

**Comment on reuse.** No other method can refer to this anonymous structure. SEP-1319 cited that limit as a maintainability problem: inline definitions prevent reuse across methods, which leads to redundancy and makes later protocol updates more complex and error-prone.

**Reply from the author.** Could the JSON-RPC definition stay as written, with a second specification added for another transport such as gRPC?

**Answer.** SEP-1319 weighed that option and chose against it. One specification per transport, maintained in parallel, would add significant maintenance overhead and could let inconsistencies appear between the versions. Separating payload definitions from RPC methods was preferred.

**Requested change.** Move the two fields into `CallToolRequestParams`, extending `RequestParams`, and declare `params: CallToolRequestParams;` in `CallToolRequest`.